**Checklist for `invalid_grant` at the code exchange**

`invalid_grant` means that the Claude Platform OAuth (beta) token endpoint refused the grant. During an authorization code exchange, check these causes:

- The code expired or was used before.
- The person who approved has since signed out.
- The `redirect_uri` or the PKCE `code_verifier` doesn't match the code, a mismatch that uses the code up.
- The customer approved again with the same scopes while their connection has a refresh token.

A refresh request can receive `invalid_grant` as well.